**Q: Is there a way to get Claude working with my Asana tasks and goals without copying everything over by hand?**

Yes. The Claude marketplace on claude.com lists an Asana connector, an integration that links Claude to Asana so you can coordinate tasks, projects, and goals. Through it, Claude gets direct access to Asana's Work Graph. The listing names four kinds of action that this access supports: searching, creating, updating, and tracking. Those actions apply to tasks, projects, and goals, so the connector covers both reading existing work in Asana and changing it from inside Claude. The marketplace page for the Asana connector has an "Add to Claude" link for adding it.